Reproducible sessions in Claude Managed Agents need a fixed agent configuration, one that stays the same even after the agent has been updated. Agent versions are immutable and numbered with sequential integers, so naming one at session creation achieves this. In Python (beta namespace of the SDK):

```python
client.beta.sessions.create(
    agent={"type": "agent", "id": agent.id, "version": agent.version},
    environment_id=environment_id,
)
```

The pinning comes from passing `agent` as an object with `"type": "agent"` and an explicit integer `version`, in place of a string ID.